**Q: For convenience I keep the MCP Inspector's key file in the same volume as the encrypted secrets. Any problem with that?**

Yes, that arrangement cancels the benefit. Encrypting the secrets file in MCP Inspector v2 changes what an attacker needs from "the file leaked" to "the file and the key leaked". When both live in one backup, volume or repository, a single leak delivers both, so the encryption gains you nothing. Store the key somewhere separate.

Even with the key apart, encryption doesn't help against someone who already has root, or the Inspector's own user, on the machine or inside the container. If that is unacceptable, switch to an OS keychain or the memory store.